An educator deciding whether AI training fits into a busy week can plan on roughly 3 hours for the Claude Academy course that Anthropic and Teach For America made for pK–12 teachers and staff. A single quiz is included, and finishing brings a completion badge. Those are the time commitment, assessment and credential attached to "AI Fluency for pK–12 educators."